**I'm worried about surprise charges. If a linked customer can't be billed, does the cost fall back to my account?**

It never falls back to you. In Linked billing (beta on the Claude API), a request marked for the customer to pay is refused when Anthropic can't bill that customer, and you aren't charged in their place.

If you still want to serve the customer, send the refused request again as one you pay for. Do that by setting `bill_to` to `self` in the body's `billing_policy` field, or by removing `billing_policy`. That option is unavailable if Anthropic has limited your organization to billing customers.